**Personal CLAUDE.md, project CLAUDE.md, company one. Which order does Claude Code read them in?**

Claude Code loads these instruction files from the broadest scope to the most specific:

1. Managed policy, the organization-wide instructions managed by IT/DevOps.
2. User instructions, your personal preferences for all projects, such as `~/.claude/CLAUDE.md`.
3. Project instructions, shared with the team in `./CLAUDE.md` or `./.claude/CLAUDE.md`.
4. Local instructions, your personal preferences for the current project in `./CLAUDE.local.md`.

As a result, a project instruction appears in Claude's context after a user instruction. In your list, the company file comes first, your personal file second, and the project file third.